An item that was capitalized but should have been expensed is a capitalization error, and so is an expense that should have been capitalized. Entries between entities raise a separate check, because one without its corresponding elimination is a missing intercompany elimination. Both errors are described in `journal-entry-prep`, the journal entry preparation skill in the finance plugin of Anthropic's knowledge-work-plugins repository.